**A warning nobody reads**

In a karaoke-app company's verification job, a signature that does not check out is written to a debug file and the run still ends green. A new hire finds the entry and asks what the team should have done.

For the beta Access Transparency transparency log, a checkpoint is the signed statement that commits to every entry so far. A valid signature by a key in Anthropic's published key fingerprints table is what proves the checkpoint came from Anthropic's transparency log service. When a checkpoint fails the signature check, treat the result as a verification failure.

The job should end in a failed state, and the team should report the checkpoint. Either of two channels works: your Anthropic account representative, or Anthropic support at https://support.claude.com.